Mei, a backend developer, has given an agent several lookup tools, yet its reports rely on the main customer record alone. She assumed that having the tools available would be enough.

The account-intelligence breakout in Anthropic's Agent SDK workshop traces how prompt wording leads to tool use. The element "Review interaction history" gets the agent to call `get_ticket` and `list_open_tickets`, and it finds interaction INT-0917, the email reporting that account A-2201's executive sponsor is leaving. The element "Check the sales playbooks" gets it to search the knowledge base, where it finds `kb-churn-signals`, the playbook ranking sponsor departure as the top leading indicator of churn.

Both phrases are in the starting `SYSTEM_PROMPT` in `config.py`. Under a prompt that only asks for a health summary, the breakout's agent typically checks neither history nor playbooks.